**I'm on Windows with Chrome. I can import my Chrome cookies into Claude Cowork's built-in browser so I stay logged in, can't I?**

Not from Chrome on Windows. Claude Cowork's built-in browser, the one Claude opens in the Cowork side panel for web tasks, supports cookie import from different browsers depending on the operating system. On macOS, you can import cookies from Chrome, Edge and Firefox. On Windows and Linux, Firefox is the browser listed for import. Importing cookies is one of two ways to handle logins: the other is to sign in once for every session. On a Windows machine with Chrome, your choices are therefore signing in that way or importing from Firefox.